`response.usage.speed` is the Python SDK attribute that tells you which speed a Claude Messages API call ran at. It holds one of two strings, `"fast"` or `"standard"`. Fast mode, the option that delivers up to 2.5x higher output tokens per second at premium pricing, is requested with `speed="fast"`, and this attribute shows what the request actually received. The example below uses Claude Opus 5.5:

```python
client = anthropic.Anthropic()

response = client.messages.create(
    model="claude-opus-5-5",
    max_tokens=1024,
    speed="fast",
    messages=[{"role": "user", "content": "Name three sorting algorithms"}],
)

print(response.usage.speed)  # "fast" or "standard"
```